An on-call engineer is about to attach his organization's encryption key to a Workspace on Claude Platform on AWS. He is unsure about one line in the key policy and wonders when a mistake there would come to light.

It shows up on the attach request itself. According to the `anthropic_workspace` data source documentation in the Anthropic Terraform provider, on Claude Platform on AWS a customer-managed key is validated against the Workspace when it is attached through `external_key_id`, the field that references the key. Because validation runs at that moment, a key-policy problem is reported as an error on that request.

He should read the response to the request. One thing to check beforehand: if the policy uses the compartment condition, the Workspace's `compartment_id` has to be in it before the key is attached.